**`client.beta.sessions.create` with a GitHub repository (Claude Managed Agents, Ruby)**

`client.beta.sessions.create` starts a session for an existing agent, and its GitHub pattern in the Ruby SDK uses five keywords: `agent`, `environment_id`, `async_tools`, `vault_ids` and `resources`. Two credentials are involved in this beta API. The vault named in `vault_ids` holds the GitHub MCP credential. The repository's own token is written as `authorization_token` directly on the `github_repository` resource.

```ruby
session = client.beta.sessions.create(
  agent: agent.id,
  environment_id: environment.id,
  async_tools: {type: "enabled"},
  vault_ids: [vault.id],
  resources: [
    {
      type: "github_repository",
      url: "https://github.com/org/repo",
      mount_path: "/workspace/repo",
      authorization_token: "ghp_your_github_token"
    }
  ]
)
```